**Connected MCP server, but the Claude Code subagent gets none of its tools**

A truncated server name can cause this. Take a server whose tools have names like `mcp__reports__v2__get_totals`. Writing `mcp__reports` in the subagent's `tools` list points at a server named `reports`, so nothing from `reports__v2` reaches the subagent. Compare the entry with the server's name as it appears inside its tool names, then put the complete name between `mcp__` and `__*`. The working entry for this server is `mcp__reports__v2__*`.